Focusing on failures within train is still open to a hillclimb analyzer, the step that studies an eval's train cases and proposes fixes to a Claude API prompt or configuration, when the split is drawn at random. The analyzer can give its attention to the train cases that failed. Hand-picking the train slice from the worst-scoring cases is different: the analyzer then only ever sees pathological examples, and its fixes target the tail of the distribution instead of the population.